An attempt to connect a customer's Claude Console organization to a platform's app is refused when that same organization already has a link to the app under a different profile. The reverse is blocked too, since a profile with an existing link can't take on another organization. Removing the current link and then linking afresh is the way to change a pairing. Both limits come from the rule in Anthropic's linked billing beta that an app pairs exactly one user profile with exactly one customer organization.